It took weeks to get from a vendor's bad material to a request for quotes from other vendors. A supply chain analyst wants to know how much of that was investigating and how much was the handoff to sourcing.

Chain 5 of Anthropic's Claude for Manufacturing plugin, supplier escape to alternate source, measures three moments: escape detected, supplier-caused determination, and RFQ (request for quote) issued. The middle timestamp belongs to the `root-cause-capa` skill, whose investigation time sits inside the chain's first segment. The skill stamps `determination_made_at` at the moment the supplier-caused flag is raised for approval.

According to the skill, this stamp is easy to omit and impossible to reconstruct afterwards. Without it, investigation time and the sourcing handoff collapse into one undifferentiated number, which the skill says would hide the half that the plugin actually moves.